**Questions developers ask about paused server-tool turns in the Claude Messages API**

*Why did my request stop before Claude gave its answer?*
Server tools, such as web search and code execution, run in a sampling loop on the server side. That loop has an iteration limit whose default is 10. On reaching it, the API might return a successful response with `stop_reason` set to `pause_turn`.

*What do I send to continue?*
Add the paused response to the conversation without editing it, then repeat the request with the same tools. In the Python SDK:

```python
messages.append({"role": "assistant", "content": response.content})
```

*Claude wrote files with the code execution tool before the pause. Will they still be there?*
Only if you return the container ID. When the paused response includes a `container`, pass its ID on the next call, for example `container=response.container.id`. A request that omits the ID starts a new container, and the files from earlier in the turn are lost.

*The final response reads as if it starts in the middle. Is something missing?*
The response that ends the sequence holds only the last part of the turn. The earlier parts are in the paused responses. Keep those too if you want to display the complete turn or carry the conversation on.

*Do the same steps apply with Resumable Messages?*
No. Resumable Messages is a beta feature that lets one turn span several requests. When a request enables it, you continue a `pause_turn` response with the response's resumption token. A continuation request that has Resumable Messages enabled but carries no token can come back as a 400 error.